**I got "No tab available" from Claude Code while it was automating Chrome. Is my extension install corrupted? Should I reinstall everything?**

A reinstall isn't the fix for this one. In Claude Code's Chrome integration, "No tab available" points to timing: Claude attempted a browser action before a tab was ready for it. Ask Claude to create a new tab and retry, with a prompt such as:

```text
Create a new tab and try that step again
```

If browser commands keep failing after that, restart the Claude in Chrome extension by disabling and re-enabling it in `chrome://extensions`.